# Two levels of usage data in the Claude Agent SDK

One call to `query()` in the Claude Agent SDK can run several steps, where a step is a single request/response cycle between the SDK and Claude. Token usage is reported at two levels: on the assistant messages that each step produces, and on the result message that closes a turn.

**The step level.** In TypeScript, every assistant message wraps a nested `BetaMessage`, reached through `message.message`. That object has an `id` and a `usage` object holding token counts. Python puts the same information directly on the message, as `AssistantMessage.message_id` and `AssistantMessage.usage`.

Assistant messages do not map one-to-one onto steps. When Claude calls tools in parallel, several assistant messages arrive with one shared `id` and identical usage data. An application that adds up all of them overstates its totals, so it has to remember the IDs it has counted and ignore repeats.

Removing duplicates yields accurate figures for input tokens and cache tokens only. The `output_tokens` value on an assistant message is a placeholder: it is the count the API had reported when the response began, before the response was generated. Real output counts come from the result message.

**The result level.** Besides output counts, the result message carries `modelUsage` in TypeScript, or `ResultMessage.model_usage` in Python. This map is keyed by model name, and each value holds that model's token counts and cost. It shows where tokens are going when an agent runs more than one model, for example Opus for the main agent and Haiku for subagents, and it counts subagent requests along with the top-level loop. The costs in the map are client-side estimates rather than authoritative billing data.